**Standalone commands in Claude Tag**

`!help`, `!configure`, `!restart`, `!status`, `!mute`, and `!unmute` are Claude Tag commands that must stand alone after the `@Claude` mention. They take no extra text. This message restarts a session:

```text
@Claude !restart
```

If you add words after it, as in `@Claude !restart and try again`, Claude Tag no longer treats the message as a command. It becomes an ordinary prompt, and the fixed action does not run.